Contributors who would rather not install the `uv` dependency manager can still work on the Anthropic SDK for Python. Three steps replace it. First, have the Python version that the anthropic-sdk-python repository specifies in `.python-version`. Second, create a virtual environment by any method. Third, install the dependencies:

```sh
$ pip install -r requirements-dev.lock
```

The repository's CONTRIBUTING.md calls this the standard `pip` setup and describes it under the heading "Without `uv`".